**Describing the result and letting Claude use the tools**

Stating the result is the user's part of a task: for instance, a one-page summary or a spreadsheet with a tab for each region. From that description, Claude draws on whichever tools the job requires. Tasks work this way in the unified Claude experience, the combined chat and Claude Cowork conversation offered on Pro, Max, and Ultra plans and, with **Chat and Cowork unified** on, Team and Enterprise plans.